The `pre-meeting` skill is one of the workflows in Claude for Financial Advisors, a plugin from Anthropic published in the GitHub repository anthropics/claude-for-financial-advisors. It prepares a client review meeting prep document for a financial advisor, covering whatever timeframe the review spans: quarterly, annual or ad hoc. The finished document includes an agenda, talking points and action items. The skill states its goal as a document "an advisor can read in 10 minutes and walk into the meeting confident."